Weeks ago, Ben declined a prompt in Claude Code about a tool he didn't recognize in his open-source project. He now needs that tool, and `claude mcp get <name>` prints:

```
Rejected (see disabledMcpjsonServers in settings)
```

This status marks an MCP (Model Context Protocol) server from the project's `.mcp.json` that a `disabledMcpjsonServers` entry rejects. `claude mcp list` doesn't print this status, so `claude mcp get <name>` is where he finds it.

Since Ben rejected the server himself when asked, he can undo the choice. From the project folder he runs:

```bash
claude mcp reset-project-choices
```

The command resets his approvals and rejections of the project's servers, so it affects his earlier approvals as well as this one rejection. He then runs `claude` in the same folder and approves the server.